**A new library goes in, and Claude's traces drop out**

A brewery tracks its batches in a Java application that asks Claude to write tasting notes. After the team added a messaging library, the Claude requests vanished from its traces, although nobody touched the tracing code.

Look at the version of `opentelemetry-api` that the build ends up with. OpenTelemetry tracing in the Anthropic Java SDK needs version 1.57.0 or later, and another dependency can set it lower. Two symptoms point to this cause: the SDK doesn't send spans to the registered tracer provider (the object that creates spans and passes them to your exporter), or it doesn't send trace context, such as the `traceparent` header, to the Claude API.

The fix is to upgrade `opentelemetry-api` to 1.57.0 or later.